An airline-catering company calls Claude Opus 5.6 on Amazon Bedrock to plan meal loads. Its developer wants zero retention, doesn't know whom to ask, and has started scripting a bucket on the assumption that one is mandatory.

On Amazon Bedrock, access to Enterprise Frontier Safeguards (EFS), the beta Zero Data Retention (ZDR) offering, comes through AWS. One condition rules it out: with a Business Associate Agreement (BAA) with Anthropic, EFS is not currently available on Amazon Bedrock.

The bucket script may be unnecessary for this model. EFS normally writes Sealed Safety Data (encrypted prompts, responses, and model reasoning) to customer-owned storage, but on Amazon Bedrock it might not write Claude Opus 5.6 data to the bucket. Eligible customers can qualify for ZDR on Claude Opus 5.6 there without one.